**Questions and answers on the Claude Tag release of October 14, 2026**

*Which accounts does the release cover?*
Anthropic's Claude changelog marks the entry as a beta and lists it for the Team and Enterprise account types. The surface is Slack and the department is "IT and admins." Its headline change is Claude Tag support for Slack Connect channels, meaning channels shared with another organization.

*What happens to a channel's access bundles when it becomes a Slack Connect channel?*
They stay in force. The changelog states: "Access bundles attached to a channel keep applying once it becomes a Slack Connect channel."

*Does Claude still refuse when a connector action needs someone's approval?*
No. As of this release, Claude asks for the approval instead of refusing. The request appears in the Slack thread as a card with the options Allow once and Deny.

*Can other people in the thread see that card?*
They cannot, because the card is private to the person whose approval is needed. The only thing visible to the others is that Claude is waiting on that person.

*How does Claude Tag handle voice clips?*
When Slack has a transcript of a voice clip, Claude reads that transcript. The changelog describes this behavior only for clips that Slack has a transcript of.

*Were the approval card and the voice clip change announced separately?*
Both were listed in the same October 14, 2026 entry, as two more changes arriving in the release that brought Slack Connect support.